An organization on Claude Platform that processes protected health information (PHI) doesn't gain access to Enterprise Frontier Safeguards (EFS) by accepting the terms, even when a Business Associate Agreement (BAA) with Anthropic is in place. A BAA also matters for platform choice: with one, neither Claude Models on Google Cloud (Google managed) nor Amazon Bedrock currently provides the feature. A company planning to offer EFS to its customers, which is in beta, needs to account for both limits.